Reading Zoom survey data is covered by four granular OAuth scopes that exist only in `:admin` and `:master` form. Answers come under `survey_management:read:list_survey_answers`, instances under `survey_management:read:list_survey_instances`, the set of surveys under `survey_management:read:list_surveys`, and a survey's info under `survey_management:read:survey`, so a full scope looks like `survey_management:read:survey:admin`. No write, update or delete scope appears for this group, which the Zoom plugin's `granular-scopes.md` in Anthropic's knowledge-work-plugins repository calls Survey Management.